**There's a "mixed" chip on one variant in my hillclimb report. Meaning?**

The rows behind that variant name more than one model. In the hillclimb/v2 `state.json` schema, a `Variant` (one version being compared, such as `"baseline"` or `"v1"`) has an optional `model` field that lists the distinct `row.model` values:

```ts
model?: string | string[]
```

The type allows a single string or an array of strings. When the field holds more than one distinct value, the renderer that builds `report.html` displays the "mixed" chip. To see which models are involved, open `state.json` and read that variant's `model` field, then check the `model` value on its rows if you expected only one.